The fiat-value filter in the tres-asset-balance-validation skill removes low-priced tokens from the DeBank data that the skill fetches. Any token where `price < 0.01` is discarded. Such a token takes no part in matching against TRES balances, is not displayed, and does not appear in reporting. The skill is part of the TRES Finance plugin for Claude Code and validates EVM wallet balances in TRES against DeBank.